**Comparing two versions of Claude Code for VS Code: 2.1.333 and 2.1.339**

Anthropic announced New Look in a changelog entry dated December 7, 2026. It is a redesign of the chat panel and the sessions list in the Claude Code extension for VS Code. Two extension versions matter for what a user can do with it, and they play different roles.

| Version | Role for New Look |
|---|---|
| 2.1.333 | The earliest version in which New Look works; it also works in later versions |
| 2.1.339 | Added New Look features, such as commands for jumping between sessions and between earlier prompts |

Version 2.1.333 is the compatibility floor. It answers the question of whether the redesign can be used at all. Version 2.1.339 answers a different question, which is whether the added features, including the jump commands, are present.

Take a developer running version 2.1.333 who wants to try the redesign. That version meets the minimum, so the developer opens the User tab of VS Code settings, checks New Look (`claudeCode.newLook`), and reloads the window. The redesigned chat panel and sessions list are then in use. The commands for moving among sessions and among previous prompts arrived with version 2.1.339, so that is the version to look for if the developer wants them. Should the developer decide against the redesign, the same `claudeCode.newLook` setting turns it off.